`bwrapPath` and `socatPath` are Linux-only options of Anthropic Sandbox Runtime (srt). The first is the absolute path to the `bwrap` binary, which is bubblewrap, the sandboxing primitive srt uses on Linux. The second is the absolute path to the `socat` binary. Each is used instead of resolving the program on `PATH`. If the given path is not executable, the result is a dependency error, and no `PATH` lookup is tried afterwards.